**Questions and answers on the corporate-legal `/tabular-review` skill**

The `/tabular-review` skill belongs to the corporate-legal plugin in the GitHub repository anthropics/claude-for-legal. It has Claude extract the same data points from many documents into a table, giving each cell a value, a state, a verbatim quote and a location.

**Does a lopsided column mean something went wrong?**
Not necessarily. For `classify` columns, where answers come from a set list of options, the normalization pass examines clusters. The skill regards 180 `consent_required` against 20 `consent_not_unreasonably_withheld` as probably real. With 195 `consent_required` against 5 `freely_assignable`, it tells Claude to examine the 5, which are either genuinely different contracts or misclassified ones.

**Which is worse, an uncertain cell or an answered cell with a bad quote?**
The second. A cell with `state: answered` whose quote does not match the document misrepresents the evidence trail, so the skill ranks it as a higher-severity failure than a cell marked `unclear` or `needs_review`. For that reason it instructs Claude to downgrade aggressively.

**How is the Excel file built?**
Claude in Excel (Office agent) is used if available. Otherwise the fallback is `openpyxl`.

**And a Google Sheets file?**
The routes are a Sheets MCP if available, the Sheets API via ADC, and a CSV-import fallback.

**Do the two spreadsheets differ in layout?**
They share one workbook structure. The files `references/excel-output.md` and `references/gsheets-output.md` describe it.